**Is a custom connector in Claude running on some lesser backend compared with one I'd add from the official catalog?**

No. In Claude, directory connectors and custom connectors run on the same infrastructure. A directory connector is an MCP server listed in the Connectors Directory, the catalog shared by claude.ai, Claude Desktop, Claude Mobile, Claude Code, and Cowork. A connector labeled custom doesn't show as a named directory entry, but it isn't placed on a separate system. A directory listing does bring things of its own, such as automatic eligibility for Suggested Connectors (Claude's in-chat recommendations), yet the infrastructure underneath is shared by both types.